Authentication for an agent's MCP servers arrives when a session is created, not when the agent is defined. A Ruby developer using Claude Managed Agents who has declared the GitHub MCP server on an agent stores a credential for that server's URL in a vault, then attaches the vault to the new session. More than one vault can be attached. The keyword on the beta method `client.beta.sessions.create` is `vault_ids:`.

```ruby
client.beta.sessions.create(
  agent: {type: "agent", id: agent.id, version: agent.version},
  environment_id: environment.id,
  async_tools: {type: "enabled"},
  vault_ids: [vault.id]
)
```